# Where does the picture live? Picking an image source type for Claude

Every image block in a request to Claude's Messages API contains a `source` object, and that object's `type` is one of three values: `base64`, `url` or `file`. The location of the image usually points to the right one.

**Your code holds the bytes.** Choose `base64`. The encoded image travels inside the request, next to a `media_type` that names its format. In Python, where `image_data` is the base64 string:

```python
{"type": "image", "source": {"type": "base64", "media_type": "image/jpeg", "data": image_data}}
```

**The image has a web address.** Choose `url`. This example block gives only the address, with neither `media_type` nor `data`:

```python
{"type": "image", "source": {"type": "url", "url": "https://platform.claude.com/docs/images/vision-example.jpg"}}
```

**The image was uploaded through the Files API.** Choose `file`. This type is a reference to that upload.

| Situation | Source type | What the block carries |
| --- | --- | --- |
| Bytes in memory | `base64` | `media_type` and `data` |
| Hosted image | `url` | `url` |
| Files API upload | `file` | A reference to the uploaded image |

A hosted image fits more than one row, because your code could also download it and encode it. The `base64` and `url` forms are two routes for delivering the same picture. Anthropic's Python vision example, which runs on `claude-opus-5-6`, sends one image both ways in two separate requests so that both shapes are visible. An application needs just one of those requests.